Footnotes under a Claude answer can be built straight from a Messages API web search response, since citations are always on for that tool. The link comes from `url` and its label from `title`. A short quotation is available in `cited_text`, limited to 150 characters of the cited content. One more value, `encrypted_index`, is a reference that has to be passed back if the conversation continues. The citation object holding all four has the type `web_search_result_location`.

```json
"citations": [
  {
    "type": "web_search_result_location",
    "url": "https://en.wikipedia.org/wiki/Claude_Shannon",
    "title": "Claude Shannon - Wikipedia",
    "encrypted_index": "Eo8BCioIAhgBIiQyYjQ0OWJmZi1lNm..",
    "cited_text": "Claude Elwood Shannon (April 30, 1916 – February 24, 2001)..."
  }
]
```